An update request from a freight-forwarding company keeps getting rejected. The team wants its top dispatcher agent to call a "customs lead" agent, and that customs lead already coordinates two helpers of its own. A developer tried switching off the customs lead's workflows, and the request still failed.

Claude Managed Agents (beta) permits only one level of delegation in a multiagent session: the session's coordinator delegates, and its subagents do not. Depth greater than 1 is a validation error. Adding an agent to a roster when that agent itself has `multiagent` set fails the agent create or update. This applies to either `multiagent` type, and disabling workflows on the rostered agent does not change it.

To get the update accepted, the team flattens the design. The dispatcher's roster holds only agents without `multiagent` set, so the customs helpers go directly under the dispatcher, and the customs lead joins only in a version without that field.